**Why would an AI agent need its own email address? What does AgentMail say it's for?**

AgentMail's listing in the Claude marketplace says that the product makes email "a first-class communication and identity channel for agents." It names three things this lets agents do: sign up for services, coordinate with people and talk to other agents. The listing ties this to the way AgentMail is built. It gives AI agents their own inboxes and supports two-way conversations, in which an agent reads an incoming thread and answers in context. By AgentMail's account, then, email serves the agent both as a way to communicate and as a form of identity.